**Decision guide: matching a question about agentic coding to a metric**

Anthropic's guide "Scaling agentic coding across your organization" holds that pilots matter only when they drive value and highlight the art of the possible. It also says that "how do we measure ROI?" remains the top question for most engineering leaders seeking wider adoption, ROI being return on investment. The questions below are paired with measures that the guide describes. Some are team practices, and others come from Activity Metrics, the tracking built into Claude Code.

**Are features shipping faster?** Look at sprint throughput. Teams whose DevOps practices are mature correlate their adoption of agentic coding with feature delivery speed.

**Do standard tasks finish sooner?** Use time-to-completion, which records the duration of standard tasks before adoption and again afterward.

**Has developers' work changed in character?** Run developer satisfaction surveys, which capture a drop in time on repetitive tasks and a rise in time on more thoughtful design work.

**Are other teams less dependent on developers?** Examine cross-team collaboration, which appears as reduced reliance on developers for prototyping and testing products before deployment.

**Is Claude Code's output being used, and does it fit?** In Activity Metrics, lines of code accepted gives the actual code volume that developers accept and use from Claude Code. Suggestion accept rate indicates how closely its suggestions align with the team's needs.

**Who is using it, and at what cost?** Activity trends follows daily active users and sessions to reveal adoption patterns. Spend tracking shows organization-wide and per-user spending at daily granularity.